Data Privacy is a key security principle of the Model Context Protocol (MCP). It places two requirements on hosts, the LLM applications that initiate connections. Hosts must obtain explicit user consent before exposing user data to servers, and hosts must not transmit resource data elsewhere without user consent. The principle adds that user data should be protected with appropriate access controls.